**My `gcloud kms keys create` line for Claude CMEK has no `--protection-level` flag. That still gives me an HSM key, correct?**

It doesn't. Omitting `--protection-level=hsm` produces a key with software protection. Software protection is an option for a Claude customer-managed encryption key (CMEK) on Google Cloud KMS, but Anthropic strongly recommends HSM protection. The command with HSM looks like this:

```bash
gcloud kms keys create <your-key-name> \
  --project=<your-project-id> \
  --location=<region> \
  --keyring=<your-keyring-name> \
  --purpose=encryption \
  --protection-level=hsm \
  --labels=anthropic-org-<ORGANIZATION_UUID>=true
```

Fill in your key name, Google Cloud project ID, location (such as `us-east5`) and key ring. `<ORGANIZATION_UUID>` is your Anthropic organization ID in lowercase, without the `org_` prefix.